Leila is building her first Claude Code plugin for a robotics lab, and she wants it to include hooks, which run on events such as `PreToolUse` and `PermissionRequest`. She writes those event names into the plugin's `hooks.json` with nothing wrapped around them. Claude Code responds with a message containing `hooks.json declares PreToolUse/PermissionRequest`.

The trouble lies in where the events sit in the file. In a plugin's `hooks.json`, Claude Code expects the hook events to be placed under a key named `hooks`.

Leila adds a `hooks` key to the file and moves her `PreToolUse` and `PermissionRequest` entries inside it, so that both events are nested under `hooks`. Any plugin author who gets this message from Claude Code makes the same edit: put the events under a `hooks` key.